**Sending one entry leaves exactly one entry**

Imagine a session with three tool entries and an update whose array lists only a fourth. Afterward the session has the fourth entry alone, and the original three are lost. Claude Managed Agents, a beta feature, treats both `tools` and `mcp_servers` this way in session updates; the behavior is called full replacement. To end up with all four entries, read the session with `GET`, append the new entry to the array that comes back, and send the complete array with `POST`.